**Decision guide: which path should connect agents to your system?**

Anthropic's April 22, 2026 post "Building agents that reach production systems with MCP" describes three paths between an agent and an external system: direct API calls, a command-line interface (CLI), and the Model Context Protocol (MCP). The steps below follow Anthropic's reasoning.

1. **Ask where the agents run.** A CLI suits local-first environments, meaning places with a filesystem and a shell. MCP suits cloud-based agents. The API is the foundation of the integration.

2. **If production agents in the cloud must reach your system, build an MCP server.** This is Anthropic's direct recommendation, and it adds that the server should be made excellent with good design patterns, such as running it remotely and grouping tools around intent.

3. **Expect to ship more than one path.** The choice is not exclusive. Anthropic's view is that mature integrations will offer all three: API, CLI and MCP.

4. **Count the later returns.** Anthropic argues that as production agents move to the cloud, MCP becomes the critical layer and the one that compounds. A remote server reaches every compatible client across any deployment environment, and the protocol handles auth, interactivity and rich semantics. When more clients adopt the spec and more extensions land in it, the same server grows more capable although its builder has shipped nothing new.

5. **Consider the shared effect.** Anthropic says that each integration built on MCP strengthens the ecosystem. Builders have fewer edge cases to solve alone and fewer bespoke integrations to maintain.

MCP does ask for a little more upfront investment, which Anthropic says is repaid in a portable integration with the semantics that feature-rich agents need.